**Tenth request, same history, small deduction**

By the tenth call of a tool-using loop, a client is sending all the earlier messages again along with the latest addition, because the full conversation travels with every request. Only that addition and whatever Claude generates next come out of the allowance, since the repeated part was already seen. This is the counting rule of task budgets, configured with `task_budget` in `output_config` and available in beta on the Claude API under `task-budgets-2026-03-13` for models that include `claude-opus-5-6`.